**Worked example: reshaping two slides with Claude for PowerPoint**

A fintech deck contains two slides that are hard to scan. Both are reworked by describing the desired visual to Claude for PowerPoint.

**Slide 1: emerging trends**

The slide has four sections, each with nested bullet points. The prompt is:

"Convert the slide into a visual layout with four blocks, one per trend. Each block should have the trend name, the key metric or growth figure, and one sentence on why it matters."

Claude returns four evenly spaced content blocks in the template's color scheme and fonts. In each block the trend name appears as a subheading, the most important number is pulled out (for AI, 8.4 billion to 69.3 billion by 2032), and a concise description is added. The blocks are native PowerPoint shapes and text boxes, not a static image, so any one of them can be moved, resized, recolored, or edited separately.

**Slide 2: competitive landscape**

Five companies are listed in a table. A table works for reference but does not show relative positioning at a glance. The prompt names both axes and says what to plot:

"Turn this table into a two-by-two matrix with revenue scale on the x-axis and growth rate on the y-axis. Plot each company based on the data in the table. Create icons for each company."

Claude builds a quadrant chart, meaning a matrix divided into four areas by the two axes, out of native shapes and positioned labels. A label can later be repositioned, an axis adjusted, or a new company added without rebuilding the visual.